**Q: Claude Managed Agents event loop: when do I exit?**

Break on either of two conditions while reading a session's event stream:

- You receive `session.status_terminated`.
- You receive `session.status_idle` and its `stop_reason` is anything other than `requires_action`.

Idle alone is not the exit signal. A `session.status_idle` event with a `stop_reason` of `requires_action` is the one idle case where your loop stays open, so check the `stop_reason` before leaving.

The non-`requires_action` group holds both terminal stop reasons and `budget_reached`. Your loop breaks on `budget_reached` too, although that one is not terminal: the Claude Managed Agents session resumes only if its budget is changed or removed.